Dana runs finance reporting for an agency that uses Claude for Government. Every Monday she signs in and copies usage figures into a spreadsheet by hand, and she wants a scheduled script to fetch them with nobody at the keyboard.

An admin API key fits this job. It is a credential that lets a script read an organization's audit events, its usage reports, or both, without anyone signing in. The key is read-only, so Dana's script can retrieve data but can't change anything. An Owner or Primary Owner creates it in the organization admin portal under **Settings > Admin API keys**; for Dana's report, the owner selects **Usage and cost reports**, which is available when the **Analytics API** setting is on. Security and reporting tools can use such keys too. A key made in the organization admin portal reads that one organization and no other.